**The Claude Code install script finished, but typing `claude` gives me "claude: command not found". Did the install fail?**

The usual cause is that your shell can't find the binary. The native installer places it at `~/.local/bin/claude`, or in `%USERPROFILE%\.local\bin` on Windows, and that directory has to be on your PATH, the list of directories your shell searches for commands.

If you use zsh or bash, add this line to `~/.zshrc` or `~/.bashrc`:

```
export PATH="$PATH:$HOME/.local/bin"
```

On Windows, add `%USERPROFILE%\.local\bin` to your PATH. In either case, restart the terminal afterward so the change takes effect, then run `claude` again from any repo to start Claude Code.